**Q: We've run our own bucket with Enterprise Frontier Safeguards for a while and are about to attach one that a customer holds. Could that affect our existing setup, or is it isolated?**

It can affect you. Attaching a customer's bucket can change whether Transcripts and Safety Cases arrive in your organization's buckets, and that includes your own bucket. For this reason, during the Enterprise Frontier Safeguards (EFS) beta on Claude Platform, talk to your Anthropic account team before you attach a customer's bucket. The same advice applies before you register a customer's key: have that conversation first. It's also worth reading what your customer can see before you connect the bucket.